Giving up Claude's past reasoning in exchange for fewer input tokens is a trade that the Claude API allows. Once blocks of thinking from previous turns are removed, Claude can't draw on what they contained. An application that uses prompt caching pays a second price, because cache matches end at the earliest block that was removed. The feature that makes this trade is named thinking block clearing.